A collector that reads each time window of the Claude Compliance API Activity Feed only once can miss cloud session deletions. After your retention policy or the Compliance API removes a session's chat, the matching record may show up hours or days later, yet `created_at` holds the moment of deletion. Re-query earlier windows and drop repeats by `id` to catch it. The activity type is `ccr_session_deleted`, and it is never written for sessions removed when a user deletes a scheduled task.